Users of a comic-book scripting studio choose a Claude model from a dropdown. The developer wants cheaper retries after refusals and needs to know which dropdown entries can have them.

The feature is fallback credit, in beta on Claude Platform with the header value `fallback-credit-2026-07-01`. A refusal can carry a token that credits the retry for what the first model read from its cache. Ten models are supported:

| Family | Model IDs |
|---|---|
| Fable | `claude-fable-5-2`, `claude-fable-5-1`, `claude-fable-5` |
| Mythos | `claude-mythos-5-2`, `claude-mythos-5-1` |
| Opus | `claude-opus-5-6`, `claude-opus-5-5`, `claude-opus-5` |
| Sonnet | `claude-sonnet-5-6`, `claude-sonnet-5-5` |

The developer can check the dropdown's IDs against this list. Choosing the retry's model is a separate step: it must be a permitted fallback model for that refusal, or the API returns ``fallback_credit_token: is not valid for model `{model}` ``.